**How to Reach Private MCP Servers with MCP Tunnels**

MCP tunnels connect Claude Managed Agents to Model Context Protocol (MCP) servers that run inside a private network, without exposing those servers to the public internet. The outline below reflects the feature as Anthropic announced it on May 19, 2026.

1. **Request access.** MCP tunnels launched in research preview on the Claude Platform, and getting started required an access request. Self-hosted sandboxes, announced the same day, were at a different stage, public beta.

2. **Decide which internal systems agents should call.** Anthropic lists internal databases, private APIs, knowledge bases and ticketing systems as services that become callable tools through MCP servers in the private network.

3. **Deploy the gateway.** The customer deploys a lightweight gateway, which makes a single outbound connection. No inbound firewall rules are needed, and no public endpoints have to be created. Traffic is encrypted end to end.

4. **Involve an organization admin.** Management of MCP tunnels belongs to organization admins, who handle it from workspace settings within the Claude Console.

5. **Use the tunnel from a supported product.** Claude Managed Agents and the Messages API both support MCP tunnels.

As an example, consider a company whose ticketing system has an MCP server on its private network. Once the company has access to the preview and has deployed the gateway, the ticketing system becomes a tool that its agents can call. The server needs no public endpoint, because the gateway's one connection runs outward.